**Q: Any sensible naming pattern for `mountPath`? I'm attaching GitHub repos to Claude Managed Agents sessions from Java and can't decide what directories to pick.**

A pattern worth copying is the one Anthropic's Java examples use: a directory under `/workspace` that carries the repository's name. The `mountPath` is the location at which a repository is mounted for the session, set on `BetaManagedAgentsGitHubRepositoryResourceParams` in the SDK's beta API. In those examples, `org/repo` goes to `/workspace/repo`, `org/frontend` goes to `/workspace/frontend`, and `org/backend` goes to `/workspace/backend`. The organization name is dropped and only the repository name becomes the folder.

```java
BetaManagedAgentsGitHubRepositoryResourceParams.builder()
    .url("https://github.com/org/frontend")
    .mountPath("/workspace/frontend")
    .authorizationToken("ghp_your_github_token")
    .build();
```

With several repositories on one session, each gets its own directory this way.